Mei exports her gateway address in one terminal tab only. Some Claude Code tasks she leaves running use the gateway, and others ignore it.

Those tasks are background sessions, managed in agent view (`claude agents`, a research preview). A shell-only `ANTHROPIC_BASE_URL`, along with the `ANTHROPIC_CUSTOM_HEADERS` and credential exported with it, reaches one only when the supervisor, which stops and restarts session processes, was itself started from a shell that exported the same gateway. Even then, it reaches the session only when she:

* backgrounds her own session with `←` or `/background`
* dispatches a session into the directory she's in
* wakes a stopped session in that directory by attaching or replying
* restarts a session in that directory with `claude respawn`

A forwarded gateway applies to that session's running process only and is never written to disk. Moving the variables into a settings file's `env` block lets background sessions read them with their other settings.